A logistics company connects Claude to its internal shipment-tracking tools through a Claude Enterprise MCP tunnel. The platform engineer typed the wrong tunnel ID at install, has since deployed the right one, and now has leftover tokens and keys with no plan for clearing them.

The fix for a wrong MCP tunnel domain or ID ends with revoking unused credentials, in this order:

1. Revoke the setup tokens obtained for the correct tunnel. This always applies.
2. Compare certificate authority (CA) fingerprints.
3. Revoke credentials on the wrong tunnel.
4. On Helm, delete the old connect token Secret if a new token replaced it.
5. With Argo CD, restore `setup.skip` and automated sync.

Steps 2 and 3 apply only when another tunnel was involved. The comparison comes before the revocation because it decides whether this install's CA must stay on the wrong tunnel.